Token counting is the way to get exact token counts for Claude, where tokens are the units into which text is encoded for the model. Run it with the model you plan to use, because tokenization differs between models. For example, Claude 4.7 and later models and Claude Mythos Preview produce approximately 30 percent more tokens for the same text than earlier models.